The `usage` object returned by the Claude Messages API holds token counts and the assigned service tier together. Beside `input_tokens`, `cache_creation_input_tokens`, `cache_read_input_tokens` and `output_tokens`, it has a `service_tier` field. In this response, `"priority"` shows that the request was assigned Priority Tier, the legacy prioritized tier that only organizations with an existing capacity commitment can use.

```json
{
  "usage": {
    "input_tokens": 410,
    "cache_creation_input_tokens": 0,
    "cache_read_input_tokens": 0,
    "output_tokens": 585,
    "service_tier": "priority"
  }
}
```